# Case study: an agent paused on Tuesday, a backup from Monday

An operations team runs a self-hosted Claude Managed Agents server. They back up its database on Monday, pause a misbehaving agent on Tuesday, and must restore the backup on Wednesday. Monday's database has no record of Tuesday's pause. A restore undoes each pause, forced stop, archive and delete that came after the backup, so the team has to keep sandboxes from starting until they repeat those actions. They work from a terminal with an administrator's credential.

The agent has access to a vault credential that it must not use, even for a few minutes. Holding back sandboxes doesn't cover this risk, because unfinished turns can restart as soon as the servers start, with their model calls and MCP calls. The team revokes the credential at the service that issued it before restoring anything.

They then follow the procedure for restoring a database backup, and stop before its "Start the old server" step. Their encryption key was rotated after Monday's backup, so they give the server both keys. Only then do they start the servers, and nothing that starts sandboxes.

Before the restore, the administrator had noted every agent whose `status.type` was `pausing` or `paused`. She now pauses each of them again, repeats each forced stop, and redoes other later changes, such as revoking keys.

Had she been unable to read the agent list beforehand, the restored list would lack Tuesday's pause. She would then note the agents that the restored list shows as `pausing` or `paused`, and pause every agent, including archived ones. Later she would unpause an agent that she hadn't noted only if she was sure that it wasn't paused before the restore.